An orchestra moved its servers to a new hosting region over the summer break. Since then, Claude hasn't reached the sheet-music catalog, and the connecting software logs `HTTP 403 Forbidden` with a token that worked in June.

In an MCP tunnel for Claude Enterprise, this line in the tunnel client's log points to the organization's restrictions, and a new token doesn't help. Check each one that the organization uses:

- **IP allowlist:** the move may have changed the egress address, the address that outbound traffic leaves from. Ask an Owner to add the missing address.
- **Forward proxy, WebSockets:** if outbound traffic passes through a forward proxy, allow WebSocket upgrades on it.
- **Forward proxy, Tenant Restrictions:** include the tunnel's organization in any Tenant Restrictions list.

For the orchestra, the allowlist is the likeliest place to begin, but the other restrictions still need a look.